**Q: "Needs the permission" badge next to a delegate in smart reports Manage access (Claude Enterprise). Meaning and fix?**

That badge means the person has no role that grants permission to run smart reports. One way this happens is being removed from the **Smart Reports delegates** group, which is how delegates get that permission. The fix is on their row: click **Add to the Smart Reports delegates role** to put them back.

Check one thing beforehand. If the automatically created **Smart Reports delegates** role has itself lost the **Smart Reports delegated admin** permission, restore that first in **Organization settings > Roles** (claude.ai/admin-settings/roles), and then add the person back.